An agent spent the weekend drafting care guides for an aquarium-supply store, in a session newer than the backup now being restored. The developer runs self-hosted Claude Managed Agents on Docker Compose and wants the guides out without altering the volume.

Session volumes are named `<project>-ws-<session-id>`, which supplies both values for this command:

```bash
project=<project>
session=<session-id>
docker volume inspect "$project-ws-$session" >/dev/null &&
docker run --rm --pull never --user 0 --entrypoint tar \
  --mount "type=volume,source=$project-ws-$session,target=/workspace,readonly" \
  "$project-sandbox" -C /workspace -cf - . > "workspace-$session.tar"
```

The copy runs only if the `docker volume inspect` check succeeds. It mounts the volume read-only at `/workspace` in the `<project>-sandbox` image and writes the contents to `workspace-<session-id>.tar`. Confirm the file list with `tar -tf`. Since an agent wrote the files, treat them as untrusted: unpack them in an empty directory and don't run `git` there.